**Worked example: testing and finishing a no-gap MCP tunnel change**

An administrator runs a Claude Enterprise MCP tunnel on one Docker Compose host. She is following the five-step method that avoids a gap: make the change, start the new proxy, start the new tunnel client, test the new project, stop the first project. Every command goes into the same shell in the deployment directory, where `OLD` names the original Compose project and `NEW` names the second. Three steps are done.

For step four she makes a tool call from Claude and reads the new proxy's log:

```bash
docker compose -p "${NEW:?}" logs mcp-proxy
```

Her call succeeds, yet the log has no matching entry. That is possible because, once the new tunnel client is connected, the old and new projects can each take calls. She keeps calling until `request completed` appears with status `200`. Status `202` would also count. None of her calls failed, so she may proceed.

Step five is one chained command:

```bash
docker compose -p "${OLD:?}" stop tunnel-client && docker compose -p "${OLD:?}" down &&
  sed -i."${NEW:?}" '/^COMPOSE_PROJECT_NAME=/d' .env && rm ".env.$NEW" &&
  printf '\nCOMPOSE_PROJECT_NAME=%s\n' "$NEW" >> .env && unset OLD NEW
```

It stops the original tunnel client, removes the original project, and writes the new name to `.env` as `COMPOSE_PROJECT_NAME`. A plain `docker compose ps` now shows the containers of the new project.